A customer asks a job shop for prices at three different order sizes, and the estimator is tempted to work out the per-piece share of machine preparation once and reuse it in every column. Setup is the one-time cost of preparing a machine for a job, and amortizing it means spreading that cost over the units ordered. The quote-build skill of the Claude for Manufacturing plugin tells Claude to recompute setup amortization at each quantity the customer asked for. The total stays the same, but it is divided by a different number of units each time, so the per-unit share changes at every break. The skill calls this the most common arithmetic error in hand-built quotes, and also the easiest one to get right mechanically.